**True or false? A self-test on deploying Claude Opus 4.8**

**1. "Legacy" means the model has been switched off.**
False. The lifecycle status of Claude Opus 4.8 is "Active (legacy)", and the model is still available.

**2. Claude Opus 4.8 could be retired in January 2027.**
False. Retirement comes no sooner than May 28, 2027, one year after the May 28, 2026 release.

**3. The model is reachable only through the Claude API and Amazon Bedrock.**
False. Seven platforms offer it: the Claude API, Amazon Bedrock, Amazon Bedrock (bedrock-runtime), Microsoft Foundry, Claude Platform on AWS, and Claude Models on Google Cloud in both its Google managed and Anthropic managed forms.

**4. Every AWS-related platform needs the `anthropic.` prefix in the model ID.**
False. Claude Platform on AWS takes the plain `claude-opus-4-8`. The prefixes belong to Bedrock: `anthropic.claude-opus-4-8` on Amazon Bedrock, and `global.anthropic.claude-opus-4-8` on Amazon Bedrock (bedrock-runtime).

**5. Both Google Cloud offerings use the same ID as the Claude API.**
True. The Google managed and Anthropic managed offerings both use `claude-opus-4-8`, and so does Microsoft Foundry.

**6. A synchronous Messages API call to Claude Opus 4.8 can return 200K tokens.**
False. The synchronous ceiling for output is 128K tokens.

**7. There is a way to get 200K tokens of output from Claude Opus 4.8.**
True. The Message Batches API allows up to 300K output tokens from this model when the `output-300k-2026-03-24` beta header is sent. The higher limit is a beta capability, and it requires both the batch route and the header.